The README of ruby-lsp, the Ruby language server plugin for Claude Code, ends with a "More Information" list of two links. One is the Ruby LSP website at shopify.github.io/ruby-lsp. The other is the GitHub repository Shopify/ruby-lsp, found at github.com/Shopify/ruby-lsp.